`leaveUrl` is the required option of `ZoomMtg.init()`, the setup call of Client View, the full-page integration of the Zoom Meeting SDK for Web. It is a string holding the URL to redirect to after the user leaves the meeting. The same call also accepts two callback functions, `success` and `error`, which report the outcome of initialization.

```javascript
ZoomMtg.init({
  leaveUrl: 'https://yoursite.com/meeting-ended',
  success: () => {},
  error: (err) => {
    console.error('Init error:', err);
  }
});
```